**`--advisor` with a model that ranks below the main model**

The `--advisor` flag picks the model that Claude consults for guidance in a single Claude Code session. If that model is able to act as an advisor but ranks below the main model, the launch doesn't fail. The session starts, background or not, and the main model works without the advisor. With Opus 5 as the main model, which accepts only Fable or Opus 5 or later, this command produces that result:

```bash
claude --advisor sonnet
```

The advisor tool is deprecated in Claude Code.